An account manager has emailed a customer to ask whether any suspect valves were fitted into finished equipment and has heard nothing back. The report is due, and a plain zero would look as if the matter were settled.

The `ncr-writeup` skill in Anthropic's Claude for Manufacturing plugin separates two kinds of zero in a containment plan:

- `qty: 0, checked: true` means somebody looked and there are none there.
- `qty: 0, checked: false` means nobody has looked, so the location is not clear and not contained.

The skill calls a location nobody has walked yet the most dangerous entry in a plan. `installed_at_customer` is very often the unchecked kind, because the plant's records cannot answer it, and the skill says to write it that way rather than leave it out. Her entry reads `qty: 0, checked: false`.